Rafael is building a study helper for a history department. Students will upload photographed maps and long PDF readings, and teachers want answers to point back to the passage they came from. He is unsure which of these pieces he must build himself.

Before writing workarounds, he can take the "Features of Claude" module of the Claude Academy course "Building with the Claude API". Its lessons are Extended thinking, Image support, PDF support, Citations, Prompt caching, Rules of prompt caching, Prompt caching in action, and Code execution and the Files API. Image support and PDF support match the uploads, and Citations matches the teachers' request. Prompt caching gets three lessons of its own. The module, available at academy.claude.com, ends with a "Quiz on features of Claude".